Take a 3,000-token classification prompt that sets `cache_control`. Against Claude Haiku 4.5 it misses the 4,096-token threshold for caching. Against Claude Haiku 5.5 the very same prompt is cached, and the developer changes nothing to make that happen. The number responsible is the minimum cacheable prompt length, which drops to 512 tokens on Claude Haiku 5.5; a 300-token prompt would still be under it.